An airline's crew-roster assistant already has a Python helper, `get_token()`, that returns Google access tokens. Its developer has been rebuilding the whole Claude client on a timer just to slip in a fresh token.

The SDK client for Claude Models on Google Cloud (Anthropic managed) accepts a token provider, a function or token source that returns an access token:

```python
from anthropic import AnthropicGoogleCloud

client = AnthropicGoogleCloud(token_provider=get_token)
```

The client asks the provider for a token on every request, so the rebuild timer can go. Caching and refreshing are the developer's job: `get_token()` should reuse a valid token and replace an expired one.

The option is `bearerTokenProvider` in TypeScript, `tokenProvider` in PHP, `.bearerTokenSupplier()` in Java, `GoogleCloudClientOptions.TokenProvider` in C#, and `Auth::token_provider()` in Rust. Go differs: its `TokenSource` option takes an `oauth2.TokenSource`, and the client caches the token until it expires.